Help-desk tickets keep reaching Nadia: staff using Claude Desktop on 3P with Google Cloud's Agent Platform (formerly Vertex AI) are asked to log in with Google again several times a day. They use in-app Google sign-in, which stores a refresh token.

The likely cause is the organization's Google Cloud session length, set in the Google Admin console under **Security > Google Cloud session control**. When a Google Workspace or Cloud Identity organization enforces a length of a few hours or less, the stored refresh token is subject to that policy, and users are prompted to sign in again each time it expires.

To keep the short policy, Nadia can mark her OAuth client as a trusted app exempt from reauthentication (see https://support.google.com/a/answer/9368756). Otherwise she can switch to a service-account key, Workforce Identity sign-in, or the gateway provider.